**Briefing: the ElevenLabs <> Claude voice assistant cookbook**

**Subject.** The `third_party/ElevenLabs` directory of the `anthropics/claude-cookbooks` repository holds a cookbook on building a low-latency voice assistant. It pairs ElevenLabs' speech processing with Claude's responses and optimizes the result in stages for real-time performance.

**The speech provider.** As the cookbook describes it, ElevenLabs supplies AI-powered APIs for speech-to-text and text-to-speech, intended for natural-sounding voice applications. Voice cloning and streaming synthesis are among the advanced features it names.

**Streaming approach.** The cookbook's Low Latency Voice Assistant Notebook examines the tradeoffs between different streaming approaches. It explains why WebSocket streaming gives the best balance of latency and quality.

**Access requirements.** An ElevenLabs API key for this project needs four permissions at minimum:

- Text to speech
- Speech to text
- Read access on voices
- Read access on models

**Key errors.** Either `AssertionError: ELEVENLABS_API_KEY is not set` or `AssertionError: ANTHROPIC_API_KEY is not set` points to configuration. The fix is to verify that `.env.example` has been copied to `.env`, that both keys are set correctly in that file, that neither contains typos or extra spaces, and that the ElevenLabs key carries the permissions listed above.

**Audio quality limit.** Occasional popping during playback is expected when the assistant's script uses MP3 on the ElevenLabs free tier. Removing it entirely requires upgrading to a paid ElevenLabs tier and modifying the script to use `pcm_44100` in place of MP3. The cookbook says that PCM format streams more cleanly, without decoding issues.